**An image whose bytes change each turn**

A harness that downloads an image from its URL again, or re-encodes an upload, before every request may send different bytes each time. For Claude models with preserved thinking (Claude Haiku 5.5, for one), changed earlier content breaks the match that the Claude API requires for later `thinking` blocks. Byte drift is a different problem from token cost, which downscaling before the first send addresses. The tool for drift is the Files API: reference the content by `file_id`, and expect the image's token cost to stay the same.